A lead programmer at a small mobile game studio keeps losing her afternoons. She opens a pull request, starts the next feature, then gets dragged back by review comments and has to hunt for someone to approve the fix. She wants that stretch handled for her without giving up the studio's say over what merges.

Claude Ship addresses this. Anthropic introduced it in beta on November 23, 2026. It reviews pull requests (PRs), fixes them, and decides what is ready to merge based on policies that each team sets. Control remains with the team: the studio chooses where Claude Ship runs and which changes need a person. She could try it on one change with the `/ship` command in Claude Code, or an admin could turn it on for a whole repository.